Finding overdue or unpaid invoices, correcting a category or status, and matching a receipt to its transaction are routine bookkeeping chores that Claude can take on. It can also list and inspect transactions, add customers or look them up, search through documents and receipts, and track time. Claude does all of this inside the user's own account through the SuperBooks connector, listed in the Claude marketplace.